**A game master that rewrites its own instructions**

In a text-adventure app, each new scene triggers some housekeeping: the code replaces the narrator's standing instructions, swaps which actions Claude may call, and shortens old turns. The paid tier runs on Claude Opus 5.5 and the free tier on Claude Sonnet 5.5.

All three habits matter for an upgrade. When Claude Opus 5.6 (`claude-opus-5-6`) and Claude Sonnet 5.6 (`claude-sonnet-5-6`) launched on December 21, 2026, Anthropic warned that code written for the matching 5.5 model can break if it edits a conversation's system prompt, tools, or earlier messages. The warning applied to both moves: Opus 5.5 to Opus 5.6, and Sonnet 5.5 to Sonnet 5.6.

Each new model has its own migration checklist. With one tier on each family, the developer should complete both the Claude Opus 5.6 checklist and the Claude Sonnet 5.6 checklist before switching either tier.